**Q: Three numbers, please: typical turnaround, worst case, and how long I have to fetch output from a Claude message batch.**

For the Message Batches API, which runs Messages API requests asynchronously, the numbers are 1 hour, 24 hours and 29 days. Most batches are done inside 1 hour. No batch runs longer than 24 hours, so that is the figure to use when a downstream step has a hard deadline. Results remain available for 29 days.

Watch the starting point of that last window. The 29 days are counted from when the batch was created, not from when it finished processing or when you first looked at it. Copy anything you need to keep beyond that window into your own storage before it closes.